"Who changed the appointment agent, and what did it look like last month?" Nobody at the veterinary clinic software firm can answer. Their Claude Platform setup was created through one-off API calls, and the only record is a wiki page that drifted out of date.

The recommended fix is the `ant` CLI, Anthropic's command-line tool, and specifically this command:

```
ant apply
```

It is the recommended way to keep six kinds of resources as version-controlled files: agents, environments, skills, memory stores, vaults and deployments. Once the definitions are files in the firm's repository, the version history answers both questions, and a proposed change can be read and reviewed like any other code change. The wiki page is replaced by the files themselves, which `ant apply` works from.